**After I send the first round of tool results, does my user need to type "continue" or something to keep Claude working on the desktop?**

No user input is involved. Computer use with `computer_toolset_20260801` runs as an agent loop, a cycle between your application and the Messages API. Your application executes Claude's tool calls, returns the results and calls the API again. The model, for example Claude Opus 5.6, analyzes those results and decides whether the task needs more work.

If more actions are needed, the next response again has a `stop_reason` of `tool_use`, so you run the new calls and send their results. If the task is complete, Claude returns a text response for the user, and the loop ends there. The tool results travel in `user` messages, but your code writes those messages, not the person.